**Mismatched ID, token or images in MCP tunnel setup**

Using a wrong tunnel ID, or a setup token issued for a different tunnel, stops MCP tunnel setup in Claude Enterprise. The tunnel's page in claude.ai tells them apart: a differing ID needs correcting, while a matching ID points to the token, which must be replaced. Both cases are logged as 404 `Tunnel not found`. If the 404 says something else, confirm that the images passed release verification and that no forward proxy strips `anthropic-beta`.